**Which plans get Claude Dashboards and Claude Motion? Same list for both?**

The lists differ. As Anthropic announced on October 8, 2026, Claude Dashboards, which builds dashboards that stay current with your data, was in beta on paid plans. Claude Motion, which makes animated explainers by writing code, was in beta on Team and Enterprise plans. Enterprise customers have one more condition to know about: both features are off by default there, and an admin turns them on in Organization settings > Artifacts.